The `mcp_servers` array of the beta MCP connector in Claude's Messages API lists Model Context Protocol (MCP) servers, and each entry has three required string fields. `type` currently supports only the value `url`. The `url` field gives the server's address and must start with `https://`. `name` is a unique identifier for the server.

```json
{
  "type": "url",
  "url": "https://example-server.modelcontextprotocol.io/sse",
  "name": "example-mcp"
}
```